**Q: Quick sanity check, since I always flip these: in `/analyze-bond-rv`, a positive residual spread means the bond is cheap?**

Yes. The LSEG Financial Analytics Plugin's `/analyze-bond-rv` command defines the residual spread as the bond's G-spread (computed against the risk-free yield curve) minus the credit curve spread at the matching maturity. Its rule reads: "Positive residual = cheap; negative = rich."

As a made-up illustration, a bond with a G-spread of 150bp against a credit curve spread of 130bp at the same maturity has a residual of +20bp and counts as cheap. If its G-spread were 110bp instead, the residual would be -20bp and the command would treat the bond as rich.